A volunteer at a community radio station wants an agent to reorder the overnight playlist, which is managed by software on a studio computer. Expecting Anthropic to call in with each request, the volunteer begins sketching a public web address, a port to open, and a scheme for checking who is calling.

Custom tools in Claude Managed Agents need none of that. The program that executes them, called the orchestrator, is a client and not a server. It holds the session's SSE stream open using the station's Anthropic API key, and `agent.custom_tool_use` events arrive on that stream. After running an allowed call, it returns `user.custom_tool_result` through `events.send()` under the same key.

Since both directions use that key on connections the orchestrator makes, no public endpoint is exposed and nothing unauthenticated is listening on the studio computer.